`AnthropicLimitedAccess` shows the naming pattern that all AWS managed IAM policies for Claude Platform on AWS share: the prefix `Anthropic`, a descriptive middle part, and the suffix `Access`. The complete set has five names:

```
AnthropicFullAccess
AnthropicLimitedAccess
AnthropicReadOnlyAccess
AnthropicInferenceAccess
AnthropicSelfHostedEnvironmentAccess
```

AWS provides these policies for common access patterns on the service, which Anthropic operates and customers reach through their AWS account.